**Telling organization-wide notices from case notices**

Some compliance review notices from Anthropic concern specific cases, and others concern the whole organization. A notice about cases lists their `rvc_...` IDs. A notice about the organization as a whole lists no case IDs at all. In the Claude API's beta Compliance API, the field that shows the difference is `case_ids` on the notice object, which `GET /v1/compliance/review/notices` returns in its `data` array.